Before launch, the founder of a startup pitch-deck critique service wants a worst-case bill: what would a month cost on the most expensive model in the current Claude lineup? That model is Claude Fable 5.2, at a base price of $8 per million input tokens and $40 per million output tokens.

A month with 5 million input tokens and 1 million output tokens comes to $40 plus $40, or $80. Claude Opus 5.6, at $4 / $20, would cost half as much for those token counts.

Claude Fable 5.2 has a 1M-token context window and a 128K-token max output on the synchronous Messages API. Its thinking is adaptive and always on, meaning that the model decides how much to think, steered by the effort parameter, which defaults to `high` on the Claude API. Its reliable knowledge cutoff is June 2026.